**Reading a text-heavy page with the browser toolset**

For articles, documentation and other pages made mostly of text, the browser toolset of the Claude platform's beta Messages API has an action that hands back the visible text as plain text, with priority given to article content. That action is `get_page_text`. A call with a placeholder `id` and an empty input, which targets the active tab, looks like this:

```json
{
  "type": "tool_use",
  "id": "example_id",
  "name": "get_page_text",
  "toolset_name": "browser",
  "input": {}
}
```